**Q: My understanding is that an environment's host list in Claude Managed Agents only governs things like bash, and the web tools follow their own domain settings. Right?**

That understanding is wrong for environments with `limited` networking. In Claude Managed Agents (beta), when the environment uses `limited` networking, its `allowed_hosts` list also applies to the `web_search` and `web_fetch` tools.

So two places shape what those tools can reach. One is the agent toolset's `configs` entry, where `allowed_domains` and `blocked_domains` restrict sites. The other is `allowed_hosts` on the environment. If `web_fetch` cannot reach a site that you listed in `allowed_domains`, look at whether the environment is `limited` and whether that host appears in `allowed_hosts`.